**Token issued, but the Claude connector still won't connect**

Sometimes the logs on a developer's server show a successful OAuth flow with a token issued, yet the MCP server still fails to connect as a connector in Claude on claude.ai or the desktop app. Two things are worth gathering at that point: the timestamps of the flow from the server's OAuth logs, and the failure's reference ID, which begins with `ofid_`. Both go into a GitHub issue filed at https://github.com/anthropics/claude-ai-mcp/issues.